**HubSpot associations in bulk: endpoints, bodies, limits?**

Associations are the links between CRM records, and HubSpot's v4 API has three batch endpoints for them under `/crm/v4/associations/{from}/{to}/batch/`. All three are `POST` requests. The HubSpot plugin's API reference in anthropics/claude-tag-plugins gives these body shapes:

```
batch/read     {inputs:[{id}]}
batch/create   {inputs:[{from:{id}, to:{id}, types:[...]}]}
batch/archive  {inputs:[{from:{id}, to:[{id}]}]}
```

The maximum for `batch/read` is 1000, and the maximum for `batch/create` is 2000. Watch the `to` field when you move between calls: `batch/create` takes a single object for `to` in each input, while `batch/archive` takes an array of objects.